**Forum answer: "Do I need a sanitizer before calling count_tokens?"**

> *Our service builds Claude API requests with a `billing_policy` field so that linked customers pay for them. We count tokens first to show an estimate. Should I write a helper that deletes `billing_policy` before the count?*

Skip the helper. Linked billing, the Claude Platform OAuth beta in which a customer's Claude organization pays for usage in your app, has no rule about stripping that field ahead of a token count. You can send the request to `/v1/messages/count_tokens` with `billing_policy` still on it.

There is one condition. The counting request has to include this beta header:

```
user-profiles-billing-2026-10-01
```

With that header present, the token counting endpoint allows the field and ignores it.

The condition follows the general rule for the feature: the header is tied to the field. Any request that sends `billing_policy` needs `user-profiles-billing-2026-10-01`, and a request that leaves the field out has no need for it. That gives you two valid ways to count:

- Keep `billing_policy` and send the header along with it.
- Drop `billing_policy`, in which case the Linked billing header is unnecessary.

The combination to avoid is the field without the header. Check for it if your counting calls and your Messages API calls go through separate client setups, where only one of them might be adding the header.

Because the endpoint ignores the field, a successful count tells you nothing about whether the customer can be billed for the real request. Also remember that endpoints, parameters and behavior can change during the beta.